Aisha has a single JavaScript file with the logic she wants Claude Code to run, and she is unsure what else has to sit next to it before Claude Code will load it.

What she is building is a Claude Code mod, which is a plugin made of three files: a manifest, a `hooks.json` pointing to the code, and the code file. She creates a directory such as `hello-tabs` containing `.claude-plugin` and `hooks` directories. The manifest goes in `hello-tabs/.claude-plugin/plugin.json`:

```json
{
  "name": "hello-tabs",
  "version": "0.1.0",
  "description": "Opens a pane with two tabs and a counter",
  "author": { "name": "Your Name" }
}
```

The entry point is named in `hello-tabs/hooks/hooks.json`:

```json
{
  "modules": ["./register.js"]
}
```

Her JavaScript then lives at `hello-tabs/hooks/register.js`, the file that the `modules` entry points to. With those three files in place, she has a complete mod.